Developers at a small accounting-software company tell their team lead, Sofia, that Claude Code now offers only the Default model, though the company policy is supposed to permit several.

The relevant key is `availableModels`, the model allowlist in Claude Code's managed settings, which an organization deploys to every developer's machine. When the value is present but invalid, Claude Code enforces it as an empty allowlist until it is fixed, leaving only the Default model available. A narrower error, such as a number among the entries, is handled differently: the non-string entry is stripped and the valid subset is enforced.

The related key `availableModelsMatch` has its own fallback. An invalid value there is treated as `exact` until fixed.

Sofia asks one developer to run `claude doctor`, which lists each invalid entry with its source and field, and then corrects the policy.